Setting `inference.api` to `messages` moves the model calls of a self-hosted Claude Managed Agents server to the Claude in Amazon Bedrock (`bedrock-mantle`) endpoint. The setting, also available as `CMA_INFERENCE__API`, applies only to the `bedrock` provider, and its other value, `invoke_model`, is the default. The change affects permissions: with `messages`, the server's AWS role needs `bedrock-mantle:CreateInference` where it would otherwise need `bedrock:InvokeModel` and `bedrock:InvokeModelWithResponseStream`.